Guests messaging a hotel chain's concierge chat wait too long for answers. The agent runs on Claude Opus 5.6, pulls policy text from a knowledge base and calls a booking tool, and the developer is about to swap models straight away.

For a Claude customer support agent, the speed fixes come in an order. The first step keeps Claude Opus 5.6 and lowers the effort level, which yields faster replies. The second step applies when that is not enough: if retrieval-augmented generation (RAG, fetching relevant information into Claude's context), tool use or long prompts still make responses too slow, try Claude Haiku 5.5. The hotel agent uses both RAG and a tool, so it may well reach that step. On Claude Haiku 5.5, `low` effort is the fastest setting, and it suits chat and short tool tasks.